An `allowed_hosts` entry in a Claude Managed Agents environment with `limited` networking is matched exactly unless it uses a wildcard. The bare name `example.com` matches that host alone and leaves `www.example.com` blocked. The wildcard `*.example.com` matches every subdomain, yet it does not match `example.com` itself. The two forms do not overlap, so permitting a domain along with its subdomains looks like this:

```json
{
  "networking": {
    "type": "limited",
    "allowed_hosts": ["example.com", "*.example.com"]
  }
}
```